**Organization settings > Connectors** is where an Owner of a Claude Team or Enterprise organization adds a connector that comes bundled with a plugin. This is a separate step, because setting the plugin's availability doesn't add its connectors. If a plugin set to **Installed by default** or **Required** includes a connector, an Owner also adds the connector on that page, and members then connect it using their own account.